`thinking.display` set to `"updates"` makes the Messages API fill in progress updates, Claude's short notes between tool calls. The feature is in beta on select models, so each request needs the `thinking-display-updates-2026-08-18` beta header. In the Python SDK:

```python
response = client.beta.messages.create(
    model="claude-opus-5-5",
    max_tokens=16000,
    thinking={"type": "adaptive", "display": "updates"},
    betas=["thinking-display-updates-2026-08-18"],
    messages=messages,
)
```

Here `client` is `anthropic.Anthropic()` and `messages` is the conversation.